**Briefing for Research IT and Data Privacy: The Local Design of Claude Science**

*Where it runs.* Claude Science is a locally run daemon, meaning a background process on a host the organization chooses. Anthropic's adoption roadmap therefore frames the first phase of a rollout, the foundation phase, around proximity to data and compute. Cloud tenancy is not the task. For most research organizations two questions need answers: which machine hosts the daemon, and whether scientists can reach it from their browser.

*What constrains it.* Three controls are named for Research IT's review in this phase:
- a sandbox at the operating-system level;
- a network egress allowlist that is deny-by-default;
- a human-approval broker, which gates code execution, file access and remote compute.

*Why the design matters.* Some groups work with NIH-controlled data, patient-level data, or sponsor IP that cannot leave the lab's machines. Anthropic's position is that, for these groups, the local-daemon model is what makes Claude Science deployable where a SaaS product would not be.

*The condition attached.* That claim comes with a review step. Quality, IT security and data privacy should examine the install footprint, the network allowlist and the compute-dispatch targets before the first scientist points Claude Science at a controlled-data folder. The roadmap places this governance scoping in parallel with the rest of the foundation work.